The volunteer coordinator at a community kitchen has been asked to help colleagues start using Claude. Several of them are nervous about AI, nobody has a technical background, and there is no money set aside for training. Anthropic offers courses and tutorials for nonprofits free of charge. They require no technical background, and their purpose is to help nonprofit teams feel confident using AI. Free training is one of the parts that Anthropic lists for Claude for Nonprofits, alongside nonprofit pricing, skills and plugins, and a network of partners. The coordinator can point colleagues to these courses and tutorials without asking for a training budget.